Before asking for help with a supplier decision, a school district's facilities coordinator wants to know what to gather so that the review isn't held up by missing information. She is deciding whether to keep the current cleaning contractor.

The `/vendor-review` skill, part of the Operations plugin in Anthropic's anthropics/knowledge-work-plugins repository, asks the user for three inputs:

1. **Vendor name:** who is being evaluated.
2. **Context:** whether this is a new vendor evaluation, a renewal decision or a comparison.
3. **Details:** contract terms, pricing, a proposal document or current performance data.

In her case, she names the contractor, states that the context is a renewal decision, and supplies the contract terms, the pricing and whatever record she has of current performance. The context corresponds to the review type (New, Renewal or Comparison) that appears in the heading of the finished review.